# Pre-launch checklist for a job that validates plugin marketplaces

A scheduled job that runs marketplace validation through the Plugins API (Claude Enterprise organizations only) calls `validate_repository` for public GitHub repositories or `validate_archive` for uploaded `.zip` files. Confirm these points before enabling it.

- **Key scope.** The Enterprise Admin API key carries `read:plugins` or `write:plugins`. A key limited to `read:org_audit` or `read:compliance_org_data` cannot call either endpoint.
- **Pacing.** The organization gets 10 validations a minute across both endpoints combined, so six repository checks and six archive checks in one minute exceed it. Validations also count as reads for rate limiting.
- **Timeout.** One validation may take up to 120 seconds, so the client waits well beyond that. A validation that runs out of time reports `manifest_error_code: "marketplace_validate_deadline_exceeded"`.
- **Logging.** The Activity Feed records nothing about validations, so the job keeps its own history if one is wanted.
- **Failure detection.** Both endpoints return a `plugin_marketplace_validation_report` saying whether `marketplace.json` is well-formed, which plugins would be skipped and why, and which have warnings. Content problems are not HTTP errors, and a source that cannot be read at all still yields a successful request with `valid: false`.
- **Separating outcomes.** `manifest_error` and `manifest_error_code` mean that nothing could be validated, because the source was unreadable or `marketplace.json` was missing, malformed or over a limit. A `total_plugin_count` of `0` is what an unreadable `marketplace.json` produces.

A Python SDK version of the last two checks:

```python
client = anthropic.Anthropic()

report = client.organization.plugin_marketplaces.validate_repository(
    repository_url="https://github.com/example-org/claude-plugins",
)
if report.manifest_error_code is not None:
    print(f"nothing validated: {report.manifest_error_code}")
elif not report.valid:
    print("a synchronization would skip plugins")
```